A man who sells knitting patterns online has no legal training and no lawyer on call. A rival shop has copied his pattern text, and he would rather skip legal fees and send the removal request himself.

The takedown skill in the ip-legal plugin of `anthropics/claude-for-legal` adds a step for him. When the `## Who's using this` section of the practice profile (the plugin's setup file) shows a non-lawyer, Claude is told to warn that a DMCA takedown is sworn under penalty of perjury, creates §512(f) exposure for bad-faith or overbroad use, and to ask whether an attorney has reviewed it.

If not, Claude generates a short brief to bring to one, covering the work, ownership, accused use, licensing check, fair-use analysis, signer and service provider. The skill argues that a few thousand dollars of attorney time now is materially cheaper than a §512(f) suit.